**Zero data retention agreement: product coverage**

A zero data retention agreement is an agreement that a commercial customer can have with Anthropic. The Anthropic Privacy Center (privacy.claude.com) addresses the scope of such an agreement in the article "I have a zero data retention agreement with Anthropic. What products does it apply to?" The article belongs to the Commercial Customers collection, which covers the API, the Console, and the Team and Enterprise plans.